`503` with `registration_pending`, from `POST /v1/organizations/plugins` in the Claude Enterprise Plugins API, tells you that the plugin exists but its registration did not complete. Do not resend the create request. Take the ID in `details.plugin_id` and upload the same files as a version of that plugin. Every other `5xx` is less certain: the plugin might have been created, so find out whether the upload was stored.